**Code review checklist for a Zoom Windows raw video renderer**

These checks compare a C++ implementation with the raw video capture example for the Zoom Windows Meeting SDK, published in the partner-built Zoom plugin in anthropics/knowledge-work-plugins. The renderer delegate named below is the class that receives frames from the SDK.

**Headers and namespace.** The example's delegate header includes `<windows.h>`, `<rawdata/rawdata_renderer_interface.h>` and `<zoom_sdk_raw_data_def.h>`, and it declares `using namespace ZOOM_SDK_NAMESPACE;`.

**Renderer creation.** Look for `createRenderer(&videoHelper, videoDelegate)` with a lowercase first letter, where `videoHelper` is an `IZoomSDKVideoSource*`. The guide specifies this global function and rules out both `CreateRenderer()` and `new` for making the renderer. On failure, the example runs `delete videoDelegate;` before returning.

**Null frames.** The example's `onRawDataFrameReceived` opens with `if (!data) return;`, so an empty pointer is never read.

**Logging rate.** The example prints frame details once every 30 frames, about once a second at 30fps, using the test `frameCount % 30 == 0`.

**Status handling.** The example's `onRawDataStatusChanged` has cases for the `RawDataStatus` values `RawData_On` and `RawData_Off`.

**File mode.** The helper `SaveToRawYUVFile` opens its output for binary appending:

```cpp
std::ofstream outputFile("output.yuv", std::ios::out | std::ios::binary | std::ios::app);
```

**Plane sizes and order.** A YUV420 frame has a brightness plane, Y, and two color planes, U and V. The example computes Y as width × height bytes and gives U and V one quarter of that each. It writes them to `output.yuv` as Y, then U, then V.